Which properties of an existing Claude Enterprise group can the Admin API's update request edit? Only one: the `name`. Even that is limited to directly created groups, since a group provisioned by the identity provider (`source_type: "scim"`) answers a rename with a 400. For a `direct` group, send the new name to `POST /v1/organizations/rbac_groups/{rbac_group_id}` using a key with the `write:rbac_groups` scope. Python SDK users reach that endpoint through `rbac_groups.update`:

```python
import anthropic

client = anthropic.Anthropic()

renamed = client.beta.organization.rbac_groups.update(
    "rbac_group_01UvWxYzAbCdEfGhIjKlMn", name="Customer Success"
)

print(renamed.id, renamed.name)
```